# Annotated event trace: one custom tool call in Claude Managed Agents

This trace follows a single question through a session in Claude Managed Agents (beta), using the Python SDK. The agent declares `get_weather` as a `{"type": "custom", ...}` tool. In the Claude Agent SDK the same function would carry `@tool` (TypeScript: `tool()`), and the SDK would dispatch it automatically.

**Step 0: the session is created.** `client.beta.sessions.create(...)` takes the place of `async with ClaudeSDKClient(...)` or `query(...)`. The CLI form is `ant beta:sessions create`, and the curl form is `POST /v1/sessions`. From this point the client and the session exchange events.

**Step 1: the client opens the stream, then sends `user.message`.**

```python
with client.beta.sessions.events.stream(session.id) as stream:
    client.beta.sessions.events.send(
        session.id,
        events=[{"type": "user.message",
                 "content": [{"type": "text", "text": "What's the weather in Tokyo?"}]}],
    )
```

The client then iterates with `for event in stream:` inside the same `with` block.

**Step 2: `agent.custom_tool_use` arrives.** The function still lives in your process, and nothing calls it for you. The arguments are in `event.input`.

**Step 3: the client replies with `user.custom_tool_result`.** The `custom_tool_use_id` field carries the `id` of the event being answered.

```python
result = get_weather(**event.input)
client.beta.sessions.events.send(
    session.id,
    events=[{"type": "user.custom_tool_result",
             "custom_tool_use_id": event.id,
             "content": [{"type": "text", "text": result}]}],
)
```

**Step 4: `agent.message` arrives.** The client collects the blocks in `event.content` whose `type` is `"text"` and prints their `text`.

**Step 5: `session.status_idle` arrives.** The client leaves the loop when `event.stop_reason` is set and `event.stop_reason.type == "end_turn"`.